An open-source maintainer is writing a thin wrapper library for a model-railway layout planner, and he likes each method's docstring to repeat what the platform says about the route it calls. Three methods still have a blank line where the data-handling note should go.

Those methods call the Claude Managed Agents endpoints `/v1/agents`, `/v1/sessions` and `/v1/environments`. The feature is in beta and requires the `managed-agents-2026-04-01` header. All three endpoints fall under the same data-handling rules, so one note serves them all:

- **HIPAA** (the US health-information law): not eligible, across all Managed Agents sub-features.
- **Zero data retention (ZDR):** not eligible, except for self-hosted Managed Agents under Legacy ZDR.

For the method that wraps `/v1/sessions`, he adds one more sentence: sessions are stateful resources, and their transcripts persist until you delete them.